**Q: We forced Claude API responses into a short fixed format and latency dropped nicely. It's only formatting, so we can skip the eval, right?**

No, run it. An output shape, meaning the format you specify for the reply, saves time by reducing the tokens the model writes, and some of the tokens it removes may be content the task needs. A format with three short fields, for instance, has nowhere to put a fourth point that a correct answer depends on. A latency measurement won't reveal that loss, because it shows only seconds. Score the shaped version on your eval, the set of test tasks you use to judge quality, and keep the format only if the results hold up.